`go get github.com/anthropics/anthropic-sdk-go/v2/mcp` is the command to run before a Go program hands MCP (Model Context Protocol) tools to Claude through the tool runner, the beta helper in Anthropic's Go SDK that automates tool use loops on the Claude API. The package it fetches turns an MCP server's tools into runner tools. Because the SDK performs that conversion, application code should not convert the tools' schemas or their results itself.

```
go get github.com/anthropics/anthropic-sdk-go/v2/mcp
```